A cap of three models and a platform-specific setup procedure apply in two places where a company can offer Enterprise Frontier Safeguards (EFS) to its customers. EFS keeps customers' safety data in a bucket that the company or the customer holds. The three models are Claude Fable 5, Claude Fable 5.1 and Claude Fable 5.2, served in beta on the Messages API, and getting started means working through the chosen platform's own setup steps. The two platforms with these limits are Claude Models on Google Cloud (Google managed) and Amazon Bedrock (bedrock-runtime).